Requests from a solar panel quoting tool began to be rejected right after the developer added `web_search_20260318` for looking up local electricity rates. The app already declared an older version of the code-running tool, which it uses to build savings graphs for homeowners.

The cause is the version pairing. The Claude API rejects older code execution versions alongside web search or web fetch tools dated `_20260209` or later. An application that needs code execution for its own purposes, such as data analysis, file processing or visualization, must include `code_execution_20260120` or later next to those web tools:

```json
{
  "tools": [
    { "type": "web_search_20260318", "name": "web_search" },
    { "type": "code_execution_20260120", "name": "code_execution" }
  ]
}
```

The declaration is there for the graphs. Dynamic filtering of search results, on Claude 4.6 and later models (Fable and Mythos included), is built into the web tools and needs no such entry.